**Change request: move all Claude Tag sessions to one shared runner pool**

*Goal.* Point every Slack workspace and channel at a single self-hosted runner pool that all members may use. The work goes through the Claude Tag API, which is in beta (header `experimental-claude-tag-2026-10-21`) and open only to Claude Enterprise organizations. The field that changes is `environment_id`, which decides where sessions run. A pool's ID begins with `ccpool_`.

*Automated part.* The API lets a script put a channel or workspace (a "level") on a pool that every member may use. The script sends this update body, with the placeholder replaced by the real ID:

```json
{"settings": {"environment_id": "ccpool_<shared pool ID>"}}
```

*Risk.* Some levels may be on a restricted pool, meaning a self-hosted pool that only some members may use. The shared target doesn't help them: changing or clearing the environment of such a level returns `400` with `runner_pool_restricted`. A preliminary read won't reveal them by its format, because it returns the restricted pool's `ccpool_` ID as it would for any pool. The script therefore records each refusal. Updates that resend a level's own stored ID are safe, since they leave the environment as it is.

*Manual part.* The list of refused levels goes to an organization owner, who moves them off their pools in claude.ai. The API has no way to make that move.

*Rollback.* Returning a level to a restricted pool is also the owner's job in claude.ai. A request that puts a level on a restricted pool gets the same `400` with `runner_pool_restricted`.

*New channels.* When a refused request also set the channel up, its `error_code` is `slack_channel_set_up_settings_refused` in place of `runner_pool_restricted`, so the script logs both codes.